# Code review: a room-booking prompt in the MCP Python SDK

The change under review adds a prompt, a saved message that people can send from a menu, to an MCP server used in Claude Code.

```python
@mcp.prompt()
def book_team_meeting(day: str) -> str:
    """Book the team meeting. Give the day as a date like 2027-03-01."""
    return (
        f"Find an available room for eight people at 9:00 a.m. on {day}. "
        "If no room is available at 9:00, try 10:00, then 11:00. "
        "Book the first room you find, "
        "and tell me which room and time you booked."
    )
```

**Function name.** The SDK takes the prompt's name straight from the function, so `book_team_meeting` is what developers will look for. It states the job clearly.

**Docstring.** This text is for users as well as maintainers. The SDK turns it into the prompt's description, and Claude Code displays that description beside the prompt in the command list that opens on typing `/`. The second sentence does what a prompt docstring should do, which is to say how each argument value is written. Keep "Give the day as a date like 2027-03-01." if the wording is edited later.

**Parameter.** `day` becomes the prompt's argument, the input that someone fills in on every run. It has no default value, which makes it mandatory. That is the right call: a default would let people omit the argument, and no date is sensible as a fallback for a meeting held on a different day each time.

**Return value.** The string contains the whole request, including the 10:00 and 11:00 fallbacks, with `{day}` as the only variable part.

Approved as written.